**Workshop exercise: prepare a coding-assistant prompt for Claude Haiku 5.5**

In this paired exercise, each participant writes a prompt that asks Claude Haiku 5.5 to rename a function across a small project.

**Part 1: read in the recommended order.** Start with "Prompting Claude Haiku 5.5", because the page for your own model comes before everything else. It sets out differences from Claude Haiku 4.5, among them verification on coding tasks, mid-turn user messages, search, JSON output with your own tools, early stopping in long agent prompts, and system prompt adherence in chatbots. The first two of these also appear in the Claude Sonnet 5.5 guide. Continue with the general techniques, which cover general principles, output and formatting, tool use, thinking, agentic systems and capability-specific tips. Participants who bring a prompt written for an earlier generation should also read the migration considerations.

**Part 2: write the task as steps.** A rename must happen in sequence and must be complete, which is the situation that calls for a numbered list or bullet points:

```text
Rename load_cfg to load_config:
1. List every file that mentions load_cfg.
2. Change the function definition.
3. Change each call to the function.
4. Report the files you edited as a bulleted list.
```

**Part 3: swap with a partner.** Choose someone with minimal context on your project and ask them to follow the prompt as written. Note each place where they hesitate or have to guess. Confusion in a colleague predicts confusion in Claude, so revise those places and repeat the swap.